**Q: Help desk is reimaging an analyst's laptop on Friday, and she's worried about her Claude conversations in Excel and the skills she uploaded. Can we save a copy beforehand?**

A: Yes. The `claude-for-msft-365-install` plugin, which admins use to deploy Claude for M365 through third-party platforms such as Amazon Bedrock or an LLM gateway, includes an export command for this situation. Run it from inside Claude before the device is rebuilt:

```
/claude-for-msft-365-install:export-data
```

It makes a read-only copy of four kinds of user data: chat history, skills, connector registrations and settings. That includes both the conversations and the skills your analyst asked about. Schedule the export ahead of the Friday reimage.